**We run a lot of computer use tasks on Claude Opus 4.8 and the budget is tight. A teammate says dropping below 1080p makes it unusable. True?**

No. For particularly cost-sensitive computer use workloads on Claude Opus 4.8, 720p and 1366×768 are both lower-cost image resolutions that still deliver strong performance. The 1080p figure comes from Anthropic's internal testing, where it gave a good balance of performance and cost.

Your own testing should decide the ideal settings, so try those resolutions on tasks representative of your workload. Effort is a second lever worth experimenting with. This Claude API parameter trades intelligence against token spend, with the levels `low`, `medium`, `high`, `xhigh`, and `max`, and adjusting it can help tune the model's behavior.